**Decision Guide: How Part 2 of the Commercial-Legal Interview Branches**

Part 2 of the cold-start-interview skill, in the commercial-legal plugin of Anthropic's claude-for-legal repository, builds a playbook of negotiating positions. Two earlier answers decide how it runs.

**Which side did you choose in Part 1?**

*Sales-side or purchasing-side alone.* Part 2 runs once and writes to the matching subsection of the practice profile, the plugin's configuration file. The other subsection keeps its placeholder pointer.

*Both.* Part 2 runs once for sales-side and writes to `### Sales-side playbook`. You build the purchasing half afterward with this command:

```
/commercial-legal:cold-start-interview --side purchasing
```

In every case the skill instructs Claude to phrase questions in the voice of the side being built and never to mix the two. A sales-side question concerns what your company offers on its own paper, as in "what cap do we offer". A purchasing-side question concerns what it accepts from counterparties, as in "what cap do we accept from vendors".

**Do you already have written positions?**

*Yes.* Share the negotiation playbook, contract standards document or fallback positions memo when asked, which happens before the playbook questions begin. If a version exists at team or department level, that is the one the skill wants as its baseline, and your personal overrides are handled separately. The skill directs Claude to pull out the positions and raise only what is missing or ambiguous. A document that covers both sides is split into the two subsections at write time.

*No.* You answer the standard questions. At the end of Part 2 the skill offers to format the same content as a standalone, team-facing playbook you can circulate, maintain or hand to a new hire.